Agent-loop efficiency offers four levers when the wait comes from the number of Claude model calls in one loop:

1. Move steps to code.
2. Use programmatic tool calling.
3. Prefetch what the application already knows.
4. Return more per call.

Two of these come with a warning. Prefetching can delay the first visible output, and returning bigger pages adds input tokens.